**Deleting a Claude organization that uses Claude Tag**

Deleting a Claude organization deletes all Claude Tag data for every paired Slack workspace, and Claude stops responding. The deletion doesn't uninstall the Slack app. Its installation credential, the token the app uses to read and post in a workspace, remains until the app is uninstalled, so uninstall it from each workspace in Slack as well. Some records about a self-hosted Agent Proxy have no set expiry.